**The `find` action of the browser toolset (Claude Messages API)**

`find` is an action in the browser toolset of the Claude Messages API. It takes a natural-language description of what to look for on a page, such as "search bar" or "add to cart button", and locates the elements that match. The result contains up to 20 matches, and they come with element references, which are identifiers like "ref_7" that point to an element on the page. An input for the action can be as short as this:

```json
{ "query": "search bar" }
```